**Parsing the `<narration>` block with `re.search`**

`re.search` with the pattern `<narration>(.*?)</narration>` and the `re.DOTALL` flag is how the Claude Cookbook's Python code pulls a slide deck narration out of a Claude API response. Here `completion` is the response text and `narration_response` is the full message. If no complete block is found, the code raises an error that reports `stop_reason`. A value of `'max_tokens'` means that the response was truncated and `max_tokens` should be raised.

```python
import re

pattern = r"<narration>(.*?)</narration>"
match = re.search(pattern, completion.strip(), re.DOTALL)
if match:
    narration = match.group(1)
else:
    raise ValueError(
        f"No complete <narration> block found (stop_reason={narration_response.stop_reason!r}). "
        "If stop_reason is 'max_tokens', the response was truncated: raise max_tokens above."
    )
```